A tripwire in anthropic-sdk-rust, the Anthropic SDK for Rust, is a test that fails and never a build of the library that fails. Code handles a generated variant, field or enum value that it doesn't name as it would an unknown one, using `_` or `..`. The lists are checked by `src/helpers/tripwires/mod.rs`. A list that is private to its module is checked by a test named `tripwire_…` placed beside it. The definition is in the repository's CLAUDE.md.